A contract manufacturer builds one fitting, under a single part number, for two customers. The program manager notices that the two ask for different supplier paperwork and wonders which version goes into the request for bids.

The supplier-quote-request skill of the Claude for Manufacturing plugin expects this case. It notes that the same part number can carry different quality clauses, the requirements a supplier must meet to ship, depending on which customer's program it is built for. In its example, one customer flows down AS9100, the aerospace standard, plus a level-3 PPAP, the full production-part approval package. Another takes the same part under ISO 9001 with a certificate of conformance, a signed statement per lot. The skill tells Claude to surface the variation and let the buyer decide, and never to merge the sets.